**Q: Quick check: Vapi is for voice agents that talk on the phone, right? And can they pick up calls as well as dial out?**

Yes to both. According to the Vapi MCP listing in the Claude marketplace, Vapi is a platform for building voice AI agents that make and answer phone calls, so its agents handle outgoing calls and incoming ones. Vapi is the platform itself. Vapi MCP is the connector that lets Claude work in your Vapi account, where it can do things such as create assistants, test them with simulations, start outbound calls and show which agent each phone number routes to.